In federal court, a securities fraud plaintiff has to plead scienter (intent to deceive, manipulate or defraud, or at minimum recklessness) with particularity that gives rise to a strong inference, because the PSLRA's heightened pleading standards apply there. Certifying a class calls for further analysis under *Halliburton* / *Amgen*. Anthropic's litigation-legal plugin records both cautions beneath the baseline elements of the claim-chart skill's §10(b) / Rule 10b-5 template.